**Steps 2, 3 and 6 of browser toolset safety**

Request interception, container egress policy and host isolation are the three safety steps, of six, that the Python and TypeScript SDKs don't apply for Claude's beta browser toolset. Interception happens in your driver, the code that operates the browser, and checks each request with the URL policy's rules. Egress policy on the container lets the network block what the driver can't see. Isolation gives the browser host a dedicated container or VM for each session.